**I'm puzzled by a result I saw: pruning did literally nothing on one test but was the biggest saver on another. How can both be true?**

The prune in Anthropic's Claude Sonnet 5 triage measurement of August 19, 2026 had a 2,000-character threshold on search results. On the 20-issue job no search result was over that length, so the prune rewrote nothing. On the long variant of the job it cost 39% less than running with no context lever, the largest saving of the three levers tested (compaction saved 32%, and context editing cost 4% more). The saving came despite a lower cache read share: 85% of prompt tokens were read from the prompt cache with the prune, against 95% with no lever.